The reliable knowledge cutoff of Claude Opus 5 (`claude-opus-5`) is May 2026. The term means the date through which the model's knowledge is most extensive and reliable. Anthropic lists a separate value, the training data cutoff, and for Claude Opus 5 it is also May 2026, so the two cutoffs fall in the same month.